**Five multi-database toolkits in Claude Science, compared**

For exploratory work that crosses several sources, Anthropic's research app Claude Science can load broader Python toolkits as skills. They differ in coverage and in the kind of search they suit.

| Toolkit | Coverage | Suited to |
|---|---|---|
| `bioservices` | 40+ services, including UniProt, ChEMBL, PubChem, Reactome, QuickGO, KEGG, Ensembl and BioMart | Pathway analysis or ID mapping through one unified interface |
| `gget` | 20+ databases, including Ensembl, UniProt, NCBI, ARCHS4, Enrichr, OpenTargets, PDB, AlphaFold and BLAST | Quick one-liner lookups |
| `biopython` (Bio.Entrez) | All NCBI Entrez databases: PubMed, Gene, Nucleotide, Protein, SRA, Taxonomy, Assembly, BioProject | Anything behind NCBI E-utilities that a more specific skill does not cover |
| `hmmer` | Pfam, UniProtKB, Reference Proteomes | Domain identification and remote homology |
| `foldseek` | AlphaFold DB, PDB100, ESMAtlas, CATH | Structural homologs that a sequence search would miss |

Both `bioservices` and `gget` reach UniProt and Ensembl, so the task decides between them. Analysis across many providers points to `bioservices`, while gene info, enrichment, a reference genome download or a fast BLAST points to `gget`.

The last two rows differ in what they compare. `hmmer` runs profile and sequence searches with phmmer, hmmscan, hmmsearch and jackhmmer, whereas `foldseek` searches by 3D structure.

Much of the material that this work involves can be viewed inside the app. Claude Science's built-in scientific renderers natively display protein structures, DNA sequences, multiple sequence alignments, genome tracks and small molecules. The app also shows spreadsheets, interactive HTML, PDFs and notebooks, along with live LaTeX and Markdown for manuscript editing.